Calling a tool whose definition it has never seen leaves a Model Context Protocol (MCP) client with no way to know which arguments to mirror into headers. In that situation the client SHOULD omit `Mcp-Param-*` headers and send the request over Streamable HTTP without them. Once it holds a definition, the requirement is stricter: the headers MUST be based on the latest copy it obtained. SEP-2243, created 2026-02-04 and preserved in Final status as a historical record, names that copy the most recently obtained `inputSchema` for the tool.